**Should I commit `.claude/my-plugin.local.md` so the whole team shares it?**

No. The plugin-settings skill in the plugin-dev toolkit treats Claude Code plugin settings files as user-local, meaning they are not to be committed. Its instruction is to always add these patterns to the project's `.gitignore`:

```gitignore
# Plugin settings (user-local, not committed)
.claude/*.local.md
.claude/*.local.json
```

The first pattern matches markdown settings files named `.claude/<plugin-name>.local.md`, including `.claude/my-plugin.local.md`. The second covers files in `.claude/` whose names end in `.local.json`. Both lines belong in the project's ignore file.